# How to let your operations tools start Claude Code work

External systems such as a deploy pipeline or a monitoring tool can start Claude Code runs through a cloud scheduled task with an API trigger. The feature is in research preview on Pro, Max, Ultra, Team, and Enterprise plans, and its API surface may change.

1. **Package the job once.** A scheduled task, previously known as a routine, saves a prompt, one or more repositories, and a set of connectors as a single Claude Code configuration that runs automatically. You will still come across the word "routines" in places.

2. **Attach an API trigger.** The task gets its own endpoint, which the caller reaches with an HTTP POST and a bearer token.

3. **Wire up deploy verification.** Make the CD pipeline call the endpoint following every production deploy. Write the prompt so that the task smoke-checks the new build, searches the error logs for regressions, and reports a go or no-go in the release channel.

4. **Wire up alert triage.** For this job, configure the monitoring tool to call the triage task's endpoint when an error threshold is crossed and to pass the alert body as `text`. In the prompt, direct Claude to investigate the alert in the fire payload, the data that arrives with the call. The task pulls the stack trace, lines it up with recent commits in the repository, and opens a draft pull request containing a proposed fix and a link to the alert. On-call reviews that PR.

5. **Add more triggers where one job has several occasions.** Triggers can be combined on the same task. A PR review task, for instance, can be fired by a deploy script while also running every night and responding to newly opened PRs.